A permission policy in Claude Managed Agents (beta) controls when an enabled tool runs. The three types, `auto`, `always_ask` and `always_allow`, all apply to tools that stay enabled on the agent. A policy is therefore not the way to take a tool away: to remove a tool from the agent entirely, disable that tool instead.